**Q: Our admins are tired of clicking through members' requests for higher spend limits in Claude Enterprise. Can a bot take some of this off their plate?**

Yes. The Spend Limits API exposes these as spend limit increase requests, and a scheduled job can work the queue in three steps:

1. Fetch pending requests from `GET /v1/organizations/spend_limit_increase_requests`.
2. Run your organization's approval policy on each one.
3. Resolve it through the `/approve` or `/deny` endpoint under `POST /v1/organizations/spend_limit_increase_requests/{id}`.

The policy is yours to write. One option is to approve automatically when the member's current `amount` (their effective cap) sits under a threshold, and send members with larger caps to a person for review. The job's Enterprise Admin API key needs `read:spend_limits` to list and `write:spend_limits` to approve or deny.